During intake for a new engagement, a senior associate has picked a confidentiality level above the ordinary one and asks where the reasons and limits get written down. The matter-workspace skill of the commercial-legal plugin (anthropics/claude-for-legal) offers three levels: standard, heightened and clean-team. For a heightened or clean-team matter, the "Notes on confidentiality" part at the end of the `matter.md` template, the matter's summary file, is the place.

It asks for three things: why the matter has that level, who may see the matter files, and whether cross-matter context is permissible even if it is globally on. The last item refers to the `Cross-matter context:` flag in the practice-level CLAUDE.md, which governs whether a skill may read files from other matters. The associate can thus record a position for this one matter separately from the practice-wide setting.